`endpoint.url_validation` is the Zoom webhook event that the Zoom plugin's chaining example handles first, ahead of the signature check. The handler reads `payload.plainToken`, computes `encryptedToken` as the HMAC-SHA256 hex digest of that token keyed with `ZOOM_WEBHOOK_SECRET`, and replies with JSON containing both values.

```js
if (req.body.event === 'endpoint.url_validation') {
  const plainToken = req.body.payload?.plainToken;
  const encryptedToken = crypto.createHmac('sha256', process.env.ZOOM_WEBHOOK_SECRET).update(plainToken).digest('hex');
  return res.json({ plainToken, encryptedToken });
}
```